**Supported, empty or absent: three ways Claude answers an OpenAI client**

Anthropic's OpenAI SDK compatibility layer lets an official OpenAI SDK send chat completion requests to the Claude API at `https://api.anthropic.com/v1/`. It is meant mainly for testing and comparing models, and for most use cases it is not considered production-ready. Whatever an OpenAI client expects to find in a reply falls into one of three groups, and knowing the group tells a developer how to treat each value.

*Supported values.* The identifying fields at the top of the response body work fully: `id`, `object`, `created` and `model`. Inside each choice, `choices[].index` and `choices[].finish_reason` are fully supported as well. Code that labels results by model, records when a completion was made or inspects why generation ended can keep reading these fields.

*Empty values.* Seven body fields never hold data. Two belong to `usage` (`usage.prompt_tokens_details` and `usage.completion_tokens_details`), two belong to the message (`choices[].message.refusal` and `choices[].message.audio`), and the other three are `logprobs`, `service_tier` and `system_fingerprint`. Because they are empty on every call, their emptiness says nothing about a particular request. An empty `choices[].message.refusal`, for example, cannot be used as evidence about what the reply contains.

*Absent values.* This group consists of HTTP headers and matters when code handles headers itself. The Claude API does not send `openai-version` or `openai-processing-ms`. It also omits `x-ratelimit-limit-requests` and `x-ratelimit-limit-tokens`, although those two have replacements: the ceilings appear in `x-ratelimit-requests` and `x-ratelimit-tokens`.

The groups lead to different fixes. A supported value needs no change. Logic built on an empty field should be switched off for Claude runs. A lookup of an absent header should be removed, or renamed where a replacement exists.